"Show me everything the inventory job produced, with its name and timing," says the operations lead of an auto parts distributor. The developer looks for a query parameter that selects one recurring Cowork job and finds none.

The Compliance API's remote session list, `GET /v1/compliance/apps/sessions/remote`, has no `scheduled_task_id` filter, so he lists sessions and matches the field in his own code. `scheduled_task_id` (for example, `trig_01HnRsTuVwXyZaBcDeFgHjK7`) identifies the task whose run started the session, and that task might no longer exist.

The match can be incomplete. The field is `null` when no task is recorded, even if a task started or ran in the session, and a run that continues an existing session leaves the value unchanged. No session field gives the task's name or schedule. The endpoint needs Claude Enterprise and a Compliance Access Key scoped `read:compliance_user_data`.